**Effort, task budgets and the thinking they share**

The effort parameter of the Claude Messages API sets how deeply Claude reasons about each step. Task budgets (beta, header `task-budgets-2026-03-13`) set how much total work Claude does over an agentic loop. The first tunes depth and the second tunes breadth, so they complement each other. Thinking tokens are part of the budget count. On a supported model such as Claude Opus 5.6, adaptive thinking, in which Claude decides when and how much to think, scales down as the budget depletes.